The code execution tool on the Claude API can take over numeric work from an agent loop. When the loop has no such work, the tool only adds tokens to every request. The Claude Cookbook's claims-adjudication eval (August 9, 2026) attached it to a Sonnet agent at medium effort with caching, and cost per task climbed from about $0.050 to about $0.058–$0.059 while the pass rate stayed at 10/10. The tool was declared in Python as follows and appended to the agent's existing tools:

```python
code_exec = {"type": "code_execution_20260120", "name": "code_execution"}
tools = TOOLS + [code_exec]
```